**Worked example: one agent, three accounts**

A team runs an agent on the Messages API that rewrites earlier messages to compact its context. It resends Claude's thinking blocks, the encrypted reasoning from previous turns. The team has three Amazon Bedrock accounts:

- **A:** created in June 2026, in the company's AWS organization
- **B:** created on September 10, 2026, in the same AWS organization
- **C:** a contractor's account that isn't linked to A or B

Preserved thinking returns an error when the system prompt, tools, or messages before a thinking block have been modified. Its account rules cover Bedrock accounts, along with Claude Platform organizations, Google Cloud Vertex AI projects, and Microsoft Foundry projects.

*Claude Opus 5.5.* The check applies only to accounts created on or after August 31, 2026 (00:00 UTC), so B gets the error and A is outside the rule. Claude Fable 5.1, Claude Sonnet 5.5, and Claude Haiku 5.5 use the same cutoff.

*Claude Fable 5.2.* Creation date is irrelevant, so both A and B get the error. Claude Mythos 5.2 also covers all API accounts.

*Handing off an unedited Claude Fable 5.2 conversation.* From A to B, the thinking stays readable, because accounts in one AWS organization are linked automatically, as are accounts sharing a Claude Platform parent organization or a Google Cloud organization. From A to C, the API drops A's thinking and continues without an error, and the next response may be slower and use more tokens, similar to a compaction. Claude Mythos 5.2, Claude Sonnet 5.5, and Claude Haiku 5.5 treat thinking from unlinked accounts the same way.